`/design` is the Claude Code command that creates a new design in Claude Design, Claude's feature for prototypes, one-pagers and other visual work. It works in Claude Code on desktop and in the terminal.

```
/design
```

The command is optional. A user can also ask Claude in plain language to turn an idea into a design.